**I've never built a Zoom chatbot. Which sample app should I look at first?**

Begin with the Chatbot Quickstart, Zoom's official tutorial, hosted at github.com/zoom/chatbot-nodejs-quickstart. That is the recommendation of the build-zoom-team-chat-app skill, the Zoom Team Chat reference inside the partner-built Zoom plugin in Anthropic's knowledge-work-plugins GitHub repository. The skill's table of sample applications has five entries, and the Chatbot Quickstart is the one marked as the recommended start. The other four are built around particular use cases, such as an AI chatbot, image search, ERP alerts or task management, while the Quickstart is described simply as the official tutorial.